"Scaling Agentic Coding Across Your Organization" is a guide from Anthropic, published on claude.com and written for technical leaders. It shares best practices for rolling out agentic coding tools, with Claude Code as its named example of such a tool. The central question it takes up is how to scale these tools from a handful of early adopters to an entire engineering organization. Its listed reading time is 37 minutes.